# True or false: Claude Haiku 5.5 migration

Decide on each statement, then read the answer.

**1. An agent on Claude Managed Agents is upgraded with the same checklist as Messages API code.**
False. The Messages API migration steps cover code that calls Claude Haiku 4.5, plus extra changes for Claude Haiku 3.5 and Claude Haiku 3. Managed Agents users follow separate steps for moving an agent to a new model.

**2. On Google Cloud, Google managed, the new ID keeps an `@` date.**
False. `claude-haiku-4-5@20251001` becomes plain `claude-haiku-5-5`. The Anthropic managed variant moves from `claude-haiku-4-5-20251001` to the same string, and Microsoft Foundry and Claude Platform on AWS move to it from `claude-haiku-4-5`.

**3. Outdated resize limits in coordinate code will raise an error.**
False. Code that rescales point or bounding-box coordinates with limits other than Claude Haiku 5.5's long-edge and visual-token limits can produce wrong coordinates with no error at all.

**4. A stored Claude Haiku 5.5 conversation should be replayed through the account that produced it.**
True. Thinking blocks go back through their original account. Code that returns thinking blocks should also keep the conversation append-only, leaving `system`, `tools` and earlier `messages` unchanged between requests.

**5. A Claude Haiku 3.5 app can keep `code_execution_20250522`.**
False. Moving to Claude Haiku 5.5 from Claude Haiku 3.5 or earlier means switching to `code_execution_20250825` or later, and switching the text editor tool to `text_editor_20250728`, in addition to the changes every starting model needs.